Hannah, a research software engineer, has a script that runs her tests when Claude finishes its turn in Claude Code. She marked it to block on failure, then broke the path on purpose, and the setting made no difference.

Her script is a `Stop` hook, and the setting was `"onFailure": "block"` (Claude Code v2.1.295 or later). The `onFailure` field has no effect on `Stop`, `SubagentStop`, `TaskCompleted`, and `TeammateIdle` hooks. On these events, exit code 2 sends Claude back to keep working, and Claude can't repair a hook that won't run. The field is equally inert on background command hooks, meaning those that set `async` or `asyncRewake`.

Hannah can still exit 2 from a working `Stop` script to keep Claude going. She saves `onFailure` for foreground hooks on events such as `PreToolUse` and `UserPromptSubmit`.